**Q: I'm new to the Python Agent SDK. What does `@tool` actually give me, and what should my function look like?**

In the Claude Agent SDK for Python (`claude_agent_sdk`), calling `tool()` returns a decorator. That decorator wraps your tool implementation and produces an `SdkMcpTool` instance, an MCP (Model Context Protocol) tool. The implementation is an async function that receives an `args` dict and returns a dict containing a `content` list:

```python
from claude_agent_sdk import tool
from typing import Any


@tool("greet", "Greet a user", {"name": str})
async def greet(args: dict[str, Any]) -> dict[str, Any]:
    return {"content": [{"type": "text", "text": f"Hello, {args['name']}!"}]}
```

The three arguments to `tool()` here are the tool's unique name, its human-readable description and its input schema. Inputs are read from the dict, as in `args['name']`.